About 23% more weekly tasks from the same number of people, at lower cost, is what Runway recorded over the four weeks following its switch to Claude Sonnet 5.5 as the default reasoning layer of Runway Agent. Separately, the proportion of video sessions in the agent that end as a finished piece with multiple shots has climbed roughly 20% since July. Both figures appear in Anthropic's customer case study about Runway.